**Does Lazy AI's leadership see hobby projects as a distraction from serious business use?**

No, its CEO has argued the opposite. Peter Szalontay, Co-Founder & CEO of Lazy AI, a platform that uses Claude to let people build web apps through conversational prompts, said in Anthropic's case study on the company: "We believe that the best way to learn is through fun passion projects." He added that what people think of as fun or as a personal project "can often lead to innovation, and many fun projects can turn into successful businesses." In his view, personal projects are a route to learning and, in many cases, to a business.